While drafting your own IAM policy for Enterprise Frontier Safeguards, in beta on Claude Platform on AWS, you may look up an action like `UpdateComplianceSettings` or `RegisterAccountExternalStorage` and fail to find it. Keep it in the policy anyway. The `aws-external-anthropic` actions covering storage destinations, Anthropic's approvals, the policy for new workspaces and the Compliance API setting are required whether or not they appear on the "IAM actions for Claude Platform on AWS" page.